Requests that worked yesterday start failing right after you give a Claude Enterprise management program its replacement Enterprise Admin API key. One possible cause is that the new key is missing a scope required by the endpoint being called. If so, the error text lists which scopes that endpoint will take, and the response status is `403 Forbidden`. Keep the old key until the calls succeed.